# `this launch's tool options`

`this launch's tool options` appears in the reason Claude Code gives when the tool options of a launch kept Code Mode from starting. Code Mode is the experimental feature in which Claude writes JavaScript that makes tool calls, and `REPL` is the tool that runs that code. To fix it, start without `--restricted`, add `REPL` to `--tools`, and remove `REPL` from both `--disallowedTools` and your `deny` rules. Then start a new session.